An integration test for a legal research tool asserts that the opening event of every stream names `claude-opus-5-6`, the model in the request. The test fails intermittently, showing some other model ID.

The tool calls the Claude API with server-side fallback, a beta feature (header `server-side-fallback-2026-07-01`) that retries a refused request on another model inside the same API call. With it enabled, `message_start` can name either the requested model or the fallback model. The fallback model appears there already in two situations: when the refusal came before any output, and when sticky routing applies.

The assertion should accept both. In Python SDK code, the starting model comes from `event.message.model` on `message_start` instead of from the request, and it is updated with `block.to.model` at each content block of type `fallback` that arrives later in the stream.